The Console session viewer is where a finished Claude Managed Agents session serves as a debugging record. A session that stays in place after its run remains available there for investigating what happened. Archiving a session makes it read-only with no unarchive, and deleting it is permanent, so either step is a deliberate choice, separate from finishing a run.